API version `2026-10-21` of the Claude API is adopted from `2023-06-01` in three steps, taken in a fixed order. Step one switches the integration to `2026-10-21`. Step two updates the code for every breaking change that affects it and also makes the code changes that the new SDK or CLI version needs. Step three tests the integration against `2026-10-21` before release. The switch from step one is not meant to ship by itself: it is released together with the fixes from step two.